**Q: cim-builder workflow: how many steps, and in what order?**

Four. The cim-builder skill in Anthropic's Investment Banking plugin (repository anthropics/financial-services) lays out this sequence for producing a Confidential Information Memorandum (CIM), the document used in a sell-side M&A process:

1. Gather source materials by asking for the available inputs.
2. Apply the standard CIM structure, a table of contents with eight sections.
3. Draft according to the skill's guidelines on tone, narrative, data, visuals, length and confidentiality.
4. Produce the output, which is a Word document and a separate Excel appendix.

Collection of inputs comes first, before any structuring or drafting begins.